**I've just run the kernel hardening commands on a Claude Code runner VM for the Agent Proxy. Can I start the runner right away?**

Reboot first, unless the settings were already in the VM image. A self-hosted runner on a Linux VM behind the self-hosted Agent Proxy (public beta) needs three kernel settings: the `smc` and `rxrpc` modules blocked, Multipath TCP turned off, and the kernel's own DNS lookups turned off. There are two accepted ways to have them ready. You can put the settings in the VM image, or you can reboot the VM after writing them and before starting the runner. To confirm the result, run the egress check script, which checks that these settings are in place.